**Retrieving compliance review notices from Go**

Listing is the one operation that anthropic-sdk-go offers for compliance review notices, so a Go program reads them as a page and not individually. The page has the type `*pagination.PageCursor[anthropic.BetaComplianceReviewNotice]` and comes from a GET on /v1/compliance/review/notices. The beta method to call for it is `client.Beta.Compliance.Review.Notices.List`, which needs no ID argument.

```go
client.Beta.Compliance.Review.Notices.List(ctx context.Context, params anthropic.BetaComplianceReviewNoticeListParams) (*pagination.PageCursor[anthropic.BetaComplianceReviewNotice], error)
```